**Q: My certs sit in `./data`, but the proxy config for Claude's MCP tunnel says `/data/tls.crt`. Typo?**

It's intentional, because those paths are inside the container. The Docker Compose file in the MCP tunnels quickstart (research preview on Claude Platform) gives `mcp-proxy` two read-only mounts:

```yaml
mcp-proxy:
  image: us-docker.pkg.dev/anthropic-public-registry/images/mcp-proxy@sha256:d243d30642d39857a0579e465cb3b9bf3ae7c1141e83143bb6856777a31467a5
  volumes:
    - ./config/mcp-proxy.yaml:/etc/mcp-gateway/config.yaml:ro
    - ./data:/data:ro
```

Your `./data` folder appears at `/data`, which is where `tls.cert_file: /data/tls.crt` and `tls.key_file: /data/tls.key` point. The config file itself lands at `/etc/mcp-gateway/config.yaml`. The proxy image is pinned by sha256 digest, and so is the `cloudflare/cloudflared` image used by the other tunnel container.